**Reading Claude's answer when block order varies**

The answer from `claude-opus-5-6` doesn't always sit at the same index of `message.content`, the block array in a Messages API response. It can follow a `thinking` block, or stand alone when the question is simple enough that Claude skips thinking. Code that assumes a position can pick the wrong block. Select by `type` instead, strip surrounding whitespace, and validate the result, as this Python snippet does for a three-option question:

```python
answer = next((block.text.strip() for block in message.content if block.type == "text"), None)
valid = answer in ("A", "B", "C")
```

With no `text` block present, `answer` is `None` and the check fails.